**Which Claude Platform method identifies an app build rather than a person?**

Suppose a Mac writing app should reach the Claude API at `api.anthropic.com` straight from each user's machine, billing the developer's workspace, with no proxy to run. Of the four authentication methods compared for Claude Platform (Workload Identity Federation, API keys, App Attest, and CLI sign-in), the one made for this case is App Attest. Its tokens carry no end-user identity, so per-user logic stays in the app. A physical device with a Secure Enclave is required, and Simulator development uses an API key instead. Support comes from the beta Claude for Foundation Models Swift package, whose APIs might change and which needs the OS 27 betas.